**I pay for Claude Pro. Do I need to buy Claude Cowork separately, and what does Pro cost anyway?**

No separate purchase is needed. Claude Cowork, the part of Claude that completes multi-step tasks across your files and tools, is included in the Pro plan. Pro costs $17 per month with the annual subscription discount, which is $200 billed up front, or $20 if billed monthly. Anthropic describes Pro as suited to quick tasks like organizing a folder or pulling together a short report. Cowork consumes limits faster than Chat, so Anthropic suggests upgrading for heavy usage. Usage limits apply, the prices exclude applicable tax, and price and plans are subject to change at Anthropic's discretion.